**`/workflows` in the Claude Code CLI**

`/workflows` is a command in the Claude Code CLI for watching dynamic workflow runs interactively. A dynamic workflow is a JavaScript orchestration script that Claude writes and a runtime executes in the background, spawning subagents in parallel or in stages. In the CLI, a workflow can also be saved with a keystroke.

```
/workflows
```